"Link and bill a customer" is the Claude Platform guide to setting up Linked billing, the beta feature that lets an OAuth app charge Claude API usage to a customer's Claude organization. It covers two jobs: linking a customer, and billing requests to that customer. The guide begins with a test customer. It is published at https://platform.claude.com/docs/en/manage-claude/oauth-apps/linked-billing/link-and-bill-a-customer. On the Claude API, only requests that send `billing_policy` need the beta header `user-profiles-billing-2026-10-01`.